Running a self-hosted Claude Managed Agents server on the `postgres` backend with no `store.credentials_encryption_key` leaves stored credentials in the database as plain text. The server refuses to start that way until `store.allow_unencrypted_credentials` is changed from its default of `false` to `true`. The option doesn't cover every deployment. A key is still needed with Docker Compose, with `git.allowed_hostnames` set, with OAuth credentials stored without a secret manager, or with a database that has ever had a key.